**Which client and method send a Safety Case response in Python?**

*I read flagged messages with a plain `anthropic.Anthropic()` client. Is responding the same setup?*

For responding through the Safety Cases API (beta), build the Python SDK client with your Admin API key from `ANTHROPIC_ADMIN_KEY`, then call `respond` with the Safety Case's ID as the first argument:

```python
import os
import anthropic

client = anthropic.Anthropic(api_key=os.environ["ANTHROPIC_ADMIN_KEY"])

case = client.beta.compliance.review.cases.respond(
    "rvc_01Hq3Zt8KpWv5NcR2yLbXs7D",
    determination="violation",
    policy_categories=["cyber"],
)

print(case.status.type)
```

The method returns the Safety Case itself, which is why the last line can print its status type. Run it only after the investigation is finished. The call closes the Safety Case, and the answer can't be changed afterward, so don't try it out on a real case ID.